Reviewers can only comment on an agent's configuration if it lives somewhere they look, such as the repository. Claude Platform supports this by letting you declare agents, skills, environments, deployments, memory stores, and vaults as files. One command then keeps the Claude API in sync with them: a new file yields a new resource, and an edited file yields an update to the existing one. That command is `ant apply`. It requires `ant` CLI version 1.30.0 or later, and vault files require 1.34.0 or later.